**Q: Someone edited one of our Claude Code agent proxy profiles last week. Is there an audit event for that, and would it show whether GitHub permissions were touched?**

Yes to both. The Compliance API (`GET /v1/compliance/activities`) returns a `ccr_agent_proxy_profile_updated` activity when the configuration of an agent proxy profile, a named bundle of access policy, is updated. The `profile_id` field identifies the profile, with values like "capp_01HX...". For GitHub, read the optional `github_access_changes` array. It holds one entry per GitHub App installation whose access changed, and each entry names its installation in `github_installation_id`. When the update did not change GitHub access, the array is empty, so an update event alone does not imply that repository access changed.